**Code review: attaching a Skill on the Claude API (Python SDK)**

This pull request calls a previously uploaded Skill, a folder of instructions built around a SKILL.md file. Here `skill` is the uploaded Skill and `activity_log` is a string.

```python
response = client.messages.create(
    model="claude-opus-5",
    max_tokens=4096,
    container={
        "skills": [
            {"type": "custom", "skill_id": skill.id, "version": "latest"}
        ]
    },
    messages=[
        {
            "role": "user",
            "content": f"Generate the daily status report from this activity log:\n\n{activity_log}",
        }
    ],
)
```

**Blocking: the code execution tool is missing.** On the API, a Skill runs inside the container of the code execution tool, so that tool has to be turned on. The container is also what lets a Skill's procedure do real work such as running scripts in a terminal. Add this argument:

```python
tools=[{"type": "code_execution_20250825", "name": "code_execution"}],
```

**Approved: the attachment.** The Skill belongs in the `skills` array inside `container`, and the entry correctly carries a `skill_id` and a `version` alongside `"type": "custom"`.

**Reply to the author's question about a beta header.** None is needed. Skills are generally available on the Claude API, and the standard `client.messages.create` is the right method. The `skills-2025-10-02` header is no longer required. Older requests elsewhere in the codebase that still send it keep working unchanged.

**Reply to the author's question about adding our review checklist Skill later.** The same request can carry it. `container.skills` is a list, so several Skills can be layered onto one call by adding another entry to the array.